A Claude Code user who tries to switch auto-update for a marketplace in `/plugin` and gets an error beginning `Auto-update for '<name>' is set by` has met an administrator's decision. The organization's managed settings fix that choice for the marketplace, on or off, so the toggle is refused. Had the administrator left the choice open, whatever the user selected would have stayed in place. The deciding value is `"autoUpdate": true` or `false` on the marketplace's managed `extraKnownMarketplaces` entry.